Every night, an agent at a mobile games studio fixes failing tests, calling tools hundreds of times. Its developer caps spending with a timer that kills the process, which leaves patches half finished.

Token consumption can grow significantly on long tasks with many tool-use iterations, and the Messages API offers a gentler way to stop. Threshold compaction (beta header `compact-2026-01-12`, edit type `compact_20260112`) summarizes older context once input tokens reach a trigger value. With `pause_after_compaction` set to true, the API returns control after each summary, using the `compaction` stop reason.

The studio's code can keep a counter of those pauses and use it to estimate cumulative usage. Once the estimate reaches the budget, the client asks the model to conclude its work. The counter lives in the client, and the resulting figure is an estimate rather than an exact total.